One refusal check can serve a codebase that streams Claude responses through several clouds. Whether a request goes to Microsoft Foundry, to either Google Cloud offering of Claude models (Google managed or Anthropic managed), to Amazon Bedrock or its bedrock-runtime variant, to Claude Platform on AWS or to the Claude API itself, a safety classifier can halt the response partway. This behavior is called a streaming refusal. In the Messages API its status is Available on all seven of those platforms, it applies to all models, and the stream reports it as `stop_reason` `"refusal"`.